Whether a Claude model accepts PDF or image input, or supports batch, citations or structured outputs, is reported as a `supported` boolean for each feature. The example response from the Claude Models API's `GET /v1/models/{model_id}` (Get a Model) has such flags under `pdf_input`, `image_input`, `batch`, `citations` and `structured_outputs`, and also under `async_tools`, `code_execution`, `context_management`, `effort`, `server_tools` and `thinking`. All of them are grouped inside the object named `capabilities`.

```json
"image_input": {
  "supported": true
}
```